**My MCP tunnel proxy on Claude Platform logs `tls handshake failed`. The cert hasn't expired, so it can't be a certificate problem. What else is there?**

It can still be the certificate, because expiry is only one of three things to verify. In MCP tunnels (research preview), the proxy logs that message when Anthropic rejects its certificate during inner TLS, the TLS connection from Anthropic to your proxy. The checklist is:

1. The server certificate has not expired.
2. The certificate's Subject Alternative Name matches `*.<tunnel-domain>`.
3. The CA that signed it is registered with Anthropic for this tunnel.

You've covered the first item. Next, compare the Subject Alternative Name with your tunnel's domain, and confirm that the signing CA is registered for this particular tunnel.